**An outage and a stale cache: what Claude Code does**

A Claude Code session that usually won't start during an Anthropic API outage, on a saved Team or Enterprise claude.ai login, can come down to the cache of server-managed settings (the organization's centrally delivered configuration) being expired or absent. Any session that gets going in that state may operate without the organization's settings until a fetch goes through. A cache that hasn't expired is applied instead, subject to exceptions. Stricter handling applies under `forceRemoteSettingsRefresh: true` or a Claude apps gateway sign-in, where a cached copy doesn't prevent an exit at startup for anything but `claude auth` subcommands.